Showing captions in real time in a Windows app built on the Zoom Video SDK comes with a tradeoff, according to the Zoom plugin's live transcription guide: the early text may be revised afterward. The messages that make this immediate display possible are called interim results, and the guide lists their type as `ZoomVideoSDKLiveTranscriptionOperationType_N`, in contrast to the final `ZoomVideoSDKLiveTranscriptionOperationType_Complete`.